Arjun has a launch announcement drafted for his meeting-notes connector: new users can now register with their Claude account. He submitted everything for review and needs to know where to look for approval and when to press send.

For signing in with Claude, which is in beta, the connector's status appears in the Claude Console. Arjun opens the app from **OAuth apps** and looks under **Connectors** on the **Settings** tab. After the status reads **Live**, the **How do you want to sign in?** dialog box reaches users within about 2 hours, so he allows for that gap before announcing. He checks on claude.ai or in Claude Desktop, because the Claude mobile apps don't show the dialog box on any plan. On the Enterprise plan it appears only on the connector's test page.